**Annotated code: a BM25 tool search request in Python**

This Claude API request, written with the Python SDK, pairs the BM25 variant of the tool search tool with one deferred tool, meaning a tool that loads only after Claude discovers it by searching.

```python
import anthropic

client = anthropic.Anthropic()

response = client.messages.create(
    model="claude-opus-5-6",
    max_tokens=2048,
    messages=[{"role": "user", "content": "Find the files that mention onboarding."}],
    tools=[
        # (A)
        {"type": "tool_search_tool_bm25_20251119", "name": "tool_search_tool_bm25"},
        # (B)
        {
            "name": "search_files",
            "description": "Search through files in the workspace",
            "input_schema": {
                "type": "object",
                "properties": {"query": {"type": "string"}},
                "required": ["query"],
            },
            "defer_loading": True,  # (C)
        },
    ],
)

print(response)  # (D)
```

**(A)** This entry switches the feature on. It carries just a `type` and a `name`. Writing `{"type": "tool_search_tool_regex_20251119", "name": "tool_search_tool_regex"}` in its place would select the regex variant. The entry has no `defer_loading` key, which satisfies the rule that at least one tool stays non-deferred.

**(B)** The complete definition of `search_files` is in `tools` even though it is deferred. A catalog of a thousand tools would list all thousand here.

**(C)** Deferral takes a single extra key. It sits beside `name`, `description` and `input_schema`, not inside the schema, and the rest of the dictionary is an ordinary tool definition.

**(D)** If `claude-opus-5-6` discovers `search_files` and calls it, the response finishes with `stop_reason: "tool_use"`. Tool search has located the tool but has not executed it. The application must run the file search itself and send the output back as a `tool_result`.